**Kicking off a deployment from CI**

*My pipeline has Claude Viewer. It can fetch deployment runs fine, but starting one is rejected. Using Claude Models on Google Cloud (Anthropic managed). Why the difference?*

Starting and reading are gated by different IAM permissions. `POST /v1/deployments/{deployment_id}/run` needs `deployments.run`, which is in `roles/claude.user` and `roles/claude.admin` only. Without it, Google Cloud returns an HTTP 403 error.

The reads succeed because `GET /v1/deployment_runs` and `GET /v1/deployment_runs/{deployment_run_id}` need `deployments.get`, and `roles/claude.viewer` has that along with the other two predefined roles. Granting the pipeline `roles/claude.user` on the Google Cloud project lets it trigger a deployment and still read the runs.